**Check the model and the platform together**

Whether a `system` message may set a new effort level depends on both model and platform. Ten models are covered: `claude-opus-5`, `claude-opus-5-5`, `claude-opus-5-6`, `claude-sonnet-5-5`, `claude-sonnet-5-6`, `claude-haiku-5-5`, `claude-fable-5-1`, `claude-fable-5-2`, `claude-mythos-5-1` and `claude-mythos-5-2`. The beta runs on Microsoft Foundry, Claude Models on Google Cloud (Google managed and Anthropic managed), Claude Platform on AWS, Amazon Bedrock, Amazon Bedrock (`bedrock-runtime`) and the Claude API, though not each model on each platform. Claude Platform on AWS, for example, lists neither Mythos model for this feature, per-message effort.